**Q: I'm new to Claude Code and keep seeing the word "session." Is that just the time my terminal is open?**

No. In Claude Code, a session is a saved conversation tied to a project directory, so it outlasts the terminal window you started it in. Claude Code stores the conversation locally on your machine while you work.

That saved copy lets you do three things. You can resume a conversation where you left off, branch it to try a different approach, or switch between tasks that each have their own conversation. For example, running `claude --continue` in a project folder reopens the most recent session for that directory.